`fromEnv()` is the static method on `AnthropicOkHttpClient` that provides the default initialization of the Anthropic Java SDK client. It takes no arguments and resolves credentials from the environment. For local development it is the preferred choice, and an API key should not be hardcoded in its place. The returned client is the starting point for Claude Managed Agents (beta) calls such as `client.beta().agents()`.

```java
import com.anthropic.client.okhttp.AnthropicOkHttpClient;

var client = AnthropicOkHttpClient.fromEnv();
```